The value `2026-10-21` appears in a header of the example curl request for Get Spend Limit, the beta Claude API endpoint that fetches one spend limit by its ID:

```bash
curl https://api.anthropic.com/v1/organizations/spend_limits/$SPEND_LIMIT_ID \
    -H 'anthropic-version: 2026-10-21' \
    -H "Authorization: Bearer $ANTHROPIC_API_KEY"
```

The header that carries it is `anthropic-version`. Its type is string, and on this endpoint it is optional rather than required.